During `/claude-api build-eval`, which builds an eval for an app powered by Claude, the user is offered a menu of things the runner can log on each case besides output quality and is asked which ones matter for the product. A user might choose refusals and `max_tokens` hits and skip the rest. The chosen side-channel metrics are then kept in the file `_state.json`, where they become `perf_fields`.